**Which chart directory is the server one in self-hosted Claude Managed Agents? I nearly pointed Helm at `kubernetes/chart`.**

`kubernetes/chart` installs the sandboxes. The server chart sits at `kubernetes/server/chart` in the release archive. Run this from the archive's top directory:

```bash
helm install cma-server kubernetes/server/chart --namespace cma-server -f cma-server-values.yaml --wait
```

The command names the Helm release `cma-server`, targets the namespace `cma-server` that you created earlier in the Kubernetes install, and reads your registry, database address and other settings from `cma-server-values.yaml`.

One rule covers failures: when a first `helm install` fails, run `helm uninstall` for that release before you install again.